**`claude plugin validate` said my marketplace passed, so the paths must be fine. Why does installing give me "Source path does not exist"?**

Passing validation doesn't prove that the directory exists. When a plugin entry in a Claude Code `marketplace.json` has a relative `source` pointing to a missing directory, `claude plugin validate` still passes. The problem surfaces at `claude plugin install`, which fails with `Source path does not exist: <path>`.

The `<path>` in that error is the absolute location Claude Code checked, so compare it with where the plugin actually sits. Relative sources are written from the marketplace root, the directory containing `.claude-plugin/`, for example `"./plugins/my-first-plugin"`. Since validation and installation catch different problems, install from your marketplace on your own machine before sharing it.